**Q: An extraction job of ours sets `tool_choice: {type: "any"}` on Claude Fable 5 purely to get structured data back. How do we port it to Claude Fable 5.2?**

Remove the forcing, because `{type: "any"}` and `{type: "tool", ...}` both return a 400 error on Claude Fable 5.2. If schema-valid JSON was the only goal, switch to JSON outputs. If you want a real tool call, use `{type: "auto"}`, name the tool in an explicit instruction, and mark the tool `strict: true` so that the call matches your schema.

One exception changes the recipe. In an organization with customer-managed encryption keys, Claude Fable 5.2 offers neither strict tool use nor JSON outputs. Such an organization keeps `{type: "auto"}` and the instruction, omits `strict`, and validates the tool input in its own code.